# How to install Claude Code and keep it current

Claude Code, Anthropic's coding agent, can be set up with or without a terminal install.

## Option 1: Claude Desktop

Download Claude Desktop, sign in with your plan and open the "Code" tab. This is the easiest route, because the app already contains Claude Code and needs no second installation.

## Option 2: the terminal

Run the command that matches your system.

```
# macOS/Linux
curl -fsSL https://claude.ai/install.sh | bash

# Windows PowerShell
irm https://claude.ai/install.ps1 | iex

# Homebrew
brew install --cask claude-code

# WinGet
winget install Anthropic.ClaudeCode
```

Then change into any repo and start it:

```
claude
```

## If the shell cannot find it

The message "claude: command not found" after an install points to your PATH, the list of directories that the shell searches for programs. The native installer places the binary at `~/.local/bin/claude`, or in `%USERPROFILE%\.local\bin` on Windows. Add that directory to PATH. On macOS or Linux, put this line in `~/.zshrc` or `~/.bashrc`:

```
export PATH="$PATH:$HOME/.local/bin"
```

Restart the terminal afterwards.

## Updates depend on the install method

A native install updates itself in the background. When you want the newest version right away, force it:

```
claude update
```

Copies installed through Homebrew or WinGet do not auto-update. Upgrade them yourself from time to time with the matching command:

```
brew upgrade claude-code
winget upgrade Anthropic.ClaudeCode
```